**Getting a bot to join and record a Zoom meeting on its own**

To join and record a Zoom meeting automatically, a bot first needs the meeting's metadata and an OBF/ZAK join token, both obtained through the `zoom-rest-api` skill. With `meeting-sdk/linux` it then joins as a visible participant, calls `StartRawRecording()`, subscribes audio/video delegates, and writes raw PCM/YUV media or sends it to a downstream pipeline. Optionally, `zoom-webhooks` together with `zoom-rest-api` receives `recording.completed` and downloads the Zoom-managed cloud recording assets. The partner-built Zoom plugin for Claude calls this chain the Automatic Join + Recording Pattern in its meeting-bots guide.